**Q: I'm wrapping Claude's file handling behind an interface in our C# codebase. What goes in and what comes out for sending and fetching a file?**

In the Anthropic C# SDK, the Claude Files API sits under `client.Files`, where `client` is an `AnthropicClient`. Two methods cover your case, and you await both:

- `Upload` takes a `FileUploadParams` and returns a `FileMetadata`, whose `ID` identifies the file.
- `Download` takes a file ID string, such as `"file_011CNha8iCJcU1wXNR6q4V8w"`, and returns an `HttpResponse`, which you read with `ReadAsStream()` or `ReadAsString()`.

The Files API types are in the namespace `Anthropic.Models.Files`, so add `using Anthropic.Models.Files;` to the wrapper class. The API is out of beta: send no beta header, and use SDK 12.41.0 or later.